# Risk register entries for an upgrade to self-hosted Claude Managed Agents 0.20.0

**R1. Database password collected by an impostor host.**
*Applies to:* every connection string that uses a password, except the Docker Compose stack's own string, which needs no change.
*Mitigation:* include `sslmode=verify-full` or `require_auth=scram-sha-256`. The latter works only where the database and any pooler support SCRAM authentication. While editing strings that you wrote, also check them for forms that stop the server from starting.

**R2. Impersonation through session metadata.**
*Applies to:* deployments with a service that trusts session metadata in headers or agent tokens.
*Cause:* 0.20.0 let a `developer` set that metadata to pose as someone else.
*Mitigation:* hold the `developer` role to people you trust.

**R3. Instructions arriving through commits.**
*Applies to:* sessions with Git repositories.
*Cause:* the release began telling agents to follow the skills in `.claude/skills`.
*Mitigation:* review who has commit access.

**R4. Authorization rules that allow too much.**
*Applies to:* deployments running their own authorization service.
*Mitigation:* update the service's rules and your settings. Left as they are, either the server doesn't start or the rules permit more than intended.

**R5. Secrets exposed or left behind.**
*Cause:* earlier releases could expose secrets, and vaults or credentials archived before 0.20.0 can leave secrets in the database or secret manager.
*Mitigation:* determine which secrets to replace. Delete the archived items, before or after the upgrade.

**R6. Data leaving sandboxes in pings.**
*Applies to:* Kubernetes, where some network plugins let pings bypass network policies.
*Mitigation:* confirm that pings are blocked.